**Do I need to wrap every Claude API call in my own retry loop when using the Rust `anthropic` crate?**

No. The Claude API Rust SDK retries failed requests itself, so an ordinary call already has retry behavior without extra code from you:

```rust
let message = client.messages().create(&params).await?;
```

Here `client` is an `anthropic::Client` and `params` is a `MessageCreateParams`. A call can still end in an error, and your code decides what to do with it. That error is an `anthropic::CallError`, and you can match on variants such as `CallError::Api` or `CallError::Timeout`. Make sure you are on the official SDK, which starts at `anthropic` 0.1.0 and is in beta. Versions 0.0.x are a community crate with a different interface.